Grace leaves her workstation running `claude remote-control` so that work on her project threads can start there. She wants those sessions to have her browser available, but she does not launch them by hand, so she has no chance to type a flag.

Claude Code handles this through the global config key `claudeInChromeDefaultEnabled`, which turns Chrome integration on by default. A session that `claude remote-control` starts for one of her project threads follows this key, just as interactive CLI sessions do. Grace sets it in `~/.claude.json`:

```json
{
  "claudeInChromeDefaultEnabled": true
}
```

One exception applies: a project-thread session in `bypassPermissions` mode does not follow the key. If Grace finds Chrome integration missing from such a session, that permission mode is the thing to check.